**Q: We honestly have no entity list to hand over. What happens in the corporate-legal plugin's Entity Management setup if I can't upload one?**

You answer questions instead, and the cold-start-interview skill in Anthropic's claude-for-legal corporate-legal plugin builds a starter entity table from your replies. It asks roughly how many active legal entities you manage, which jurisdictions matter, and who your registered agent is. It asks whether you use an entity management system or a spreadsheet, and how the cap table is kept (Carta, Shareworks, Ledgr, manually, or not applicable). It also covers who owns routine filings such as annual reports, foreign qualifications and registered agent renewals, whether subsidiaries have their own governance cadence or are effectively dormant holding companies, and whether intercompany agreements exist, such as services agreements, IP licenses or loans.